A design agency moved offices in March, and its April Claude API bill still shows the old street address. The operations lead plans to ask Anthropic for a corrected copy.

That request can't be fulfilled, because issued Claude API invoices can't be modified. The name, address, and tax information printed on an invoice come from the billing details on file at the moment it was issued, and the agency hadn't updated them yet. What she can do is fix the details for the future by going to Console Settings > Billing and entering the new address. The change applies to future invoices only, so the April invoice keeps the old address. For the agency's upcoming name change, she schedules the update in Console Settings > Billing before the next invoice is issued.